Making a plugin available to @Claude everywhere takes a single step when the plugin sits on an identity profile bound at org scope. The alternative, attaching it agent scope by agent scope, creates recurring work: each new channel needs the plugin added again, and all of the scopes must be kept in sync manually. For that reason, "Put plugins on identity profiles, not directly on agent scopes" is one of the best practices in `config-guide`, a skill in claude-tag-troubleshoot, Anthropic's Claude Code plugin for setting up and debugging @Claude.